Switching off Anthropic Human Review for a workspace starts an irreversible record of Anthropic personnel access to covered data on Claude Platform and on Claude Models on Google Cloud (Anthropic managed). Enabling the Enterprise Frontier Safeguards (EFS) beta or attaching a customer-managed key does the same there, and those two actions are the triggers on Claude Platform on AWS. The change happens workspace by workspace. Companies that offer EFS to customers have different rules, limited to the organization that carries customers' traffic. This record is called Access Transparency.